**Can my standard users install Claude Desktop on 3P themselves on Windows?**

*Most of our staff have no admin rights. Do I just email them the installer?*

No. On Windows, installing the `.msix` package of Claude Desktop requires administrator rights, so standard users can't install it on their own. For Claude Desktop on third-party (3P), which is the standard Claude Desktop app plus a managed configuration that turns on third-party inference mode, an administrator provisions the `.msix` package for all users of each device. You can do that with Intune or another software-distribution tool. Once the package is provisioned, the app reaches each user, standard users included, after they next sign in to Windows.